`configs` is the MCPToolset field that holds settings for individual tools, keyed by tool name. An MCPToolset is the entry in the `tools` array that configures a remote Model Context Protocol (MCP) server's tools in Claude's MCP connector, a beta Messages API feature. Paired with `default_config` set to `{"enabled": false}`, `configs` forms an allowlist: tools start disabled, and the named ones are turned on.

```json
{
  "type": "mcp_toolset",
  "mcp_server_name": "example-mcp",
  "default_config": {"enabled": false},
  "configs": {
    "tool1": {"enabled": true},
    "tool2": {"enabled": true}
  }
}
```